Porting a Claude Platform on AWS client between SDK languages means renaming the two settings that supply region and API key at client creation, without environment variables.

| Language | Region | API key |
| --- | --- | --- |
| Rust | `.region()` | `Auth::ApiKey` |
| Java | `.region()` | `.apiKey()` |
| C# | `AwsClientOptions.AwsRegion` | `AwsClientOptions.ApiKey` |
| Go | `AWSRegion` | `APIKey` |
| TypeScript, PHP | `awsRegion` | `apiKey` |

Java and Rust share the region method but differ on the key. In Python, the same two options are named `aws_region` and `api_key`.